**Coordinator sessions when a subagent is paused**

A coordinator's session isn't paused when you pause an agent that it uses as a subagent on a self-hosted Claude Managed Agents server. Its sandbox can keep its access, and the subagent's calls can start or finish even at `paused`. The list of the paused agent's sessions omits these coordinator sessions. Find the coordinators whose sessions have the agent in `agent.multiagent` (`Agent.Multiagent` in the C# and Go SDKs) and pause each one.